An administrator at a translation agency tidies up old accounts in the Claude Console and archives one that looks unused. Soon the agency's portal can't renew credentials for any of its clients, and its retry loop keeps producing the same error.

The portal uses Linked billing in Claude Platform OAuth (beta), and the archived account was the app's operator service account. When that account is changed or archived, every refresh of a working customer token at `auth.claude.com` gets `unauthorized_client`. Sending the refresh again can't help.

Usually, `unauthorized_client` points to a cause that you fix before resending, such as a missing default workspace or `offline_access` no longer on the app, and `error_description` tends to name it. So when this error hits all refreshes, check whether someone changed or archived the operator service account, and if so, stop the retry loop.